**Why an invoiced organization's new app accepts only test users**

A developer whose organization Anthropic invoices for API usage creates a Linked billing app and finds that only named test users can link to it. Those users also have to enter a spend cap, the limit on what the app can bill them each month, no higher than $50 USD. This is expected in the Claude Platform OAuth beta. The app is in **Testing**, the starting stage that applies to invoiced billing organizations as it does to others.